**Code review: first step of a project tagging script (Python SDK)**

*Context:* this script begins an integration that sets project tags (beta) on claude.ai projects for a Claude Enterprise organization. A project tag pairs a tag key such as `cost_code` with a value such as `CC-4410`.

```python
client = anthropic.Anthropic()

for tag_key in client.beta.organization.apps.project_tag_keys.list():
    print(f"{tag_key.key}: {tag_key.id}")
```

**Credentials.** The client picks up its key from `ANTHROPIC_API_KEY`, so put the Enterprise Admin API key there. Listing is a `GET` request, which `read:project_tags` covers. The later steps that send `POST` requests will need `write:project_tags`, and pulling project IDs from the Analytics API will need `read:analytics`. Please confirm the key's scopes now.

**Beta header.** Nothing in the code sets `ce-project-tags-2026-10-09`, and that is fine. Every request to the project tag endpoints needs that value in the beta header, but the SDK adds it. Make sure the deployment runs the latest SDK version.

**Printing both fields.** Keeping `key` and `id` side by side is useful, because they aren't interchangeable. Setting or removing a project's tags takes the name, such as `cost_code`. Adding a value to a tag key's list takes the ID, such as `tkey_011CApj74oBi3YEPAowfXi4W`.

**Remaining work.** This covers only the lookup. After it, the script should add the value to the tag key's list when the key requires that, find the project's ID, and set the tag. Reports then count the project's usage under that value.